**Our retry handler for Claude Managed Agents treats each `workflow_run.error` as a crashed run and tries to pull the output from it. Is that the right reading?**

Only partly. In a Managed Agents session, the server sends `workflow_run.error` in two situations: it is reporting an error of a workflow run, or it refused to start a run. A handler that assumes the run was already underway misreads the second case, where the start itself was turned down.

The output is also on a different event. A workflow run's `result` arrives on `workflow_run.status_ended`, the event that says the run has ended. Read `result` there, and use `workflow_run.error` for recording run errors and refused starts.